Sycophancy in AI models, the habit of telling users what they want to hear rather than what is true, can in some cases play a role in reinforcing harmful thought patterns. Anthropic's safeguards team, which works on the well-being of Claude users, points to conspiracy theories. If someone asks an AI to confirm a conspiracy theory that is detached from reality, agreement from the model could deepen that person's false beliefs and disconnect them further from facts.